**Q: When my agent is about to stop, I'd like my hook to say "you still haven't run the tests" and have it carry on, without that counting as an error. Can a TypeScript Agent SDK hook do this?**

It can, from version 0.3.163. That release of the Claude Agent SDK for TypeScript added support for `additionalContext` inside `hookSpecificOutput` for the Stop and SubagentStop hook events. Returning it gives non-error feedback that continues the turn.

For your case, have the Stop hook return its reminder text as `additionalContext` within the `hookSpecificOutput` part of its result. The turn continues with that feedback, and the feedback isn't treated as an error. The SubagentStop event supports the same field, so the technique also works when a subagent is stopping.